**Q: I copied the MongoDB Atlas fraud-review notebook for Claude Managed Agents into an empty folder and ran the pip cell, but it can't import `mongodb_on_cma`. What did I miss?**

The install cell covers PyPI packages only:

```
%pip install -q "anthropic>=2.0.0" pymongo python-dotenv cryptography pyjwt
```

The notebook also imports the adjacent `mongodb_on_cma/` package and `utilities.py`, so it has to run from a clone of the cookbook repo. As for the packages themselves, the Anthropic Python SDK drives Claude Managed Agents through its beta surface, `client.beta.*`. `pymongo` is the host-side data path to MongoDB. `python-dotenv` loads your `.env` file. `cryptography` and `pyjwt` sign and verify the AP2 mandates, which the helper module `ap2_mandates.py` handles for you.